Silence after a status line doesn't tell an app that Claude has hung. Reasoning can continue past the final line, so the pause shouldn't be treated as a stall. For users to keep seeing progress during that stretch, the app can add an estimated token count to the same stream. The lines in question are thinking titles, a beta feature of the Claude Messages API that streamed requests turn on with `display: "titles"` and the `thinking-display-titles-2026-12-01` beta.